**What does hooking HubSpot up to Claude Tag actually get us?**

*We run sales out of HubSpot, and people keep asking me whether Claude could look up deals for them. What would it be able to see, and where?*

Once an admin connects HubSpot to Claude Tag, Claude can read your pipeline, deal, and contact data. It can pull that state in any channel where the HubSpot connector is on, so the reach depends on where the connector is enabled. What it reads in HubSpot is set up through a private app, for which the admin selects the read scopes needed; contacts, companies, and deals are the typical choices.